Consider an application whose Claude API requests pass through a gateway, and whose P-384 test ends in a failed TLS handshake. The gateway's outgoing connections are where the configuration has to change. An operator should not disable existing TLS versions or curves while making the edit, since doing so may break connections. The change itself is to enable TLS 1.3, which is recommended, or to enable the P-384 curve `secp384r1`.